**Four topics revised together in Anthropic's consumer terms**

Easier-to-understand wording, a revised meaning for the defined term "Providers," clearer language about updates to Anthropic's software, and clearer language about open source software all arrived in a single revision. Anthropic presented these four items as the key changes in its summary for users. The revision that contained them was the Consumer Terms of Service update effective April 15, 2024.